**Q: New to MCP. Is `clientInfo` just one of the client's capabilities?**

No. In SEP-2575 (created 2025-06-18), the Model Context Protocol's stateless proposal, they are separate fields with separate jobs. `clientInfo` has the type `Implementation` and serves identity and UI purposes. `clientCapabilities` has the type `ClientCapabilities` and serves feature negotiation. The SEP observed that a single field for all client metadata would reduce overhead in a per-request model, and it listed three options as an open question: fold `clientInfo` into `ClientCapabilities`, keep it as its own per-request `_meta` field, or use another mechanism, such as sending it only via the `subscriptions/listen` RPC. After the SEP became Final, PR #3002 made `io.modelcontextprotocol/clientInfo` optional request metadata that clients SHOULD include on every request unless specifically configured not to.